**Q: I left Write and Edit out of my Claude Code subagent, so it's read-only now, right?**

Not while it has Bash. This subagent has no Write or Edit tool but can still change files through Bash:

```yaml
---
name: safe-researcher
description: Research agent with restricted capabilities
tools: Read, Grep, Glob, Bash
---
```

Using `disallowedTools` leaves the same gap. This definition removes only Write and Edit:

```yaml
---
name: no-writes
description: Inherits the available tools except file writes
disallowedTools: Write, Edit
---
```

The `no-writes` subagent keeps Bash, MCP tools, and the rest of its available tools. In both definitions, check the tools that remain as well as the ones you removed.